**Q: I'm new to generative art. What level of quality does Anthropic's algorithmic-art skill actually push Claude toward? Is it just "throw some randomness on a canvas"?**

The bar is much higher than that. The algorithmic-art skill is a set of instructions in the anthropics/skills GitHub repository that guides Claude in making generative art with p5.js. Its craftsmanship requirements tell Claude to create algorithms that feel as if they emerged through countless iterations by a master generative artist. Claude is told to tune every parameter carefully and to make sure every pattern emerges with purpose. In the skill's own words: "This is NOT random noise - this is CONTROLLED CHAOS refined through deep expertise."